Table 1, Baseline Characteristics by Treatment Arm, appears in section 9.4.5 of protocols written with the clinical-trial-protocol skill in Anthropic's life-sciences repository. Its purpose is to demonstrate that treatment groups are comparable at baseline, and it uses the intent-to-treat (ITT) population, meaning all randomized participants analyzed as randomized. The variables span demographics, disease characteristics, prior treatments, baseline efficacy measures and baseline laboratory values. Its three columns are Intervention Arm, Control Arm and Total. Continuous variables appear as mean ± SD and median (range), and categorical variables as n (%).